**A conversation on the last day of an MCP tunnel setup in Claude Enterprise**

Priya had set up OAuth for an MCP server that Claude reaches through an MCP tunnel, and she was briefing Tomas, who would operate it.

**Tomas:** You used Tunnel OAuth configuration, the connector setting that holds the endpoint URLs. Would I verify things differently if we had published split metadata, with both metadata documents edited to point Claude at tunnel hostnames?

**Priya:** No. With either method, you go to your own connector settings in claude.ai and connect the connector. Do it from a device that can reach the authorization endpoint, which is the OAuth sign-in URL.

**Tomas:** What do I look at to know that it worked?

**Priya:** The connector's status. You sign in, you approve access, and claude.ai then shows the connector as connected.

**Tomas:** Once that's done, is there anything left for me to track?

**Priya:** Tunnel credentials have lifetimes, so you need to know how long each one lasts. The tunnels also have maximums. Both are in the limits and credentials reference for Claude Enterprise MCP tunnels, so take the figures from there.

**Tomas:** My manager will ask whether the tunnel secures this server. Can I say yes?

**Priya:** Not as a blanket answer, because a tunnel doesn't cover everything. Its security model has two parts: what the tunnel protects, and what remains. Read both parts and give your manager both.